Thinking blocks on Claude models with preserved thinking become invalid when something before them is edited: the tools, the system prompt or an earlier message. Modifying a tool definition and adding the web search tool are two examples. A Claude API request that sends those invalidated blocks back can receive a 400 error. To avoid it, change tools or instructions by appending a message instead of editing what came earlier.